Two fields named `id` appear in Claude's reply to an open-air cinema's scheduling tool, and the developer grabbed the top one to label the forecast being sent back. It was the wrong choice. In a Claude Messages API response, the top-level `id` identifies the message, as in `msg_014p7gG3wDgGV9EUtLvnow3U`. The other sits inside the `tool_use` block, which is Claude's call to a tool:

```json
{
  "type": "tool_use",
  "id": "toolu_01T1x1fJ34qAmk2tNTrN7Up6",
  "name": "get_weather",
  "input": { "city": "San Francisco" }
}
```

A result is tied to its call by repeating that inner value. The `tool_result` block, sent in a `user` message of the next request, copies it into `tool_use_id`:

```json
{
  "type": "tool_result",
  "tool_use_id": "toolu_01T1x1fJ34qAmk2tNTrN7Up6",
  "content": "Morning fog, then sun. High of 64°F, wind 15 mph."
}
```

The fix is to read `id` from the `tool_use` block in `content` and leave the message's `id` out of it.